Terminal-dialog commands are Claude Code's built-in commands that open an interactive panel in the terminal, and they behave differently in the Claude Desktop Code tab. `/config` opens **Settings > Code** or **Settings > Claude Code**. Some others, such as `/ide`, reply with `isn't available in this environment`. To manage permission rules and configuration, edit the settings files directly or run the commands from the standalone CLI.